A marketing coordinator uploaded her company's colors, fonts, and tone rules to Claude as a reusable workflow, yet the presentations it produces ignore them. She has gone back to pasting the rules into every chat. What she uploaded is a custom skill, and when Claude isn't using one there are four things to try:

- Confirm the skill is toggled on in the skills list.
- Read its description field and make sure it clearly explains when the skill should be used.
- Check that the instructions inside are clear and well-structured.
- Ask more explicitly, for example: "Use my brand guidelines skill to create a presentation."

The description matters because a specific one tells Claude when to invoke the skill.